# Worked example: predicting the names users see in a Claude Code plugin

Every component of a Claude Code plugin has a name the user sees. Take a plugin called `my-plugin` with these files: `skills/review/SKILL.md`, `commands/about.md`, `commands/db/migrate.md`, `agents/security-reviewer.md` and `.mcp.json`. Its manifest sets no keys that change the default locations.

**The skill.** Skills follow `/<plugin>:<directory>`. The directory is `review`, giving `/my-plugin:review`. Were the frontmatter to contain `name: check`, only the last segment would change and the result would be `/my-plugin:check`.

**The commands.** A command is a single Markdown file run by name, with the same frontmatter a skill takes. `commands/<file>.md` maps to `/<plugin>:<file>`, so the first file is `/my-plugin:about`. The `db` subdirectory contributes a segment of its own, so the second is `/my-plugin:db:migrate`.

**The agent.** A subagent is a separate assistant that Claude can delegate to, and its name has the form `<plugin>:<name>`. The frontmatter `name` field supplies `<name>`, with the file name as the fallback when the field is missing. With `name: security-reviewer`, or with no `name` at all in this file, the agent is `my-plugin:security-reviewer`. A user calls it explicitly as `@agent-my-plugin:security-reviewer`.

**The MCP server.** An MCP server gives Claude tools from an external system. `.mcp.json` sits at the plugin root and lists servers under `mcpServers`:

```json
{
  "mcpServers": {
    "db": {
      "command": "node",
      "args": ["${CLAUDE_PLUGIN_ROOT}/server.js"]
    }
  }
}
```

This starts a local server from a script within the plugin, and `/mcp` shows it as `plugin:my-plugin:db`.